Swapping the management key of one Claude Enterprise organization starts and finishes in the same place. The new Enterprise Admin API key is made there, in a section labeled **Keys**, and the outgoing key is removed there once the program has been moved over and checked. A key made this way covers that organization only. The place is the API settings page of claude.ai, listed as **API** under **Organization settings**.